A listing in Anthropic's directory, the catalog of plugins and connectors that people browse inside Claude, works across Claude's apps. The developer submits it one time, and it then appears in each app that supports what the plugin contains. Which apps show the listing therefore depends on the plugin's components, such as skills, commands, agents, hooks, or MCP server references.